An HR coordinator named Dana made a Claude plugin that answers questions about onboarding steps, and she wants all 300 employees to have it. She has opened the share dialog and is hunting for an "everyone" choice, with the staff list ready to paste in name by name as a fallback.

That choice isn't there. **Share**, available on Claude Team and Enterprise plans, reaches only members of the sharer's own organization and has no option for the whole organization.

The route to everyone is **Publish to org**. Publishing puts the plugin in the organization's library, where an Owner decides who can find and install it. Whether Dana can publish depends on the **Publishing** setting an Owner has chosen, and under the **Requires review** setting the plugin waits for an Owner to approve it.